**A Managed Agents session can't use its MCP servers: check the organization**

When an agent in Claude Managed Agents declares Model Context Protocol (MCP) servers and its sessions still can't use them, one possible cause lies above the agent definition. An organization admin may have disabled MCP access in the Claude Console, which takes MCP servers away from sessions for as long as it stays off. After the admin re-enables it, allow up to an hour for the change to apply. The setting to inspect, on the **Capabilities** page, is **Allow access to the MCP connector**.